**Q: Do I have to send version or beta headers when I add a workspace to a Claude API telemetry destination, and what types are they?**

Both are optional on the beta endpoint Add a Telemetry Destination Workspace (`POST /v1/organizations/telemetry_destinations/{destination_id}/workspaces/{workspace_id}`). It accepts `anthropic-version`, which is a string, and `anthropic-beta`, which is an array of AnthropicBeta values. A typical request sets the version header and omits the beta header:

```bash
curl https://api.anthropic.com/v1/organizations/telemetry_destinations/$DESTINATION_ID/workspaces/$WORKSPACE_ID \
    -X POST \
    -H 'Content-Length: 0' \
    -H 'anthropic-version: 2026-10-21' \
    -H "Authorization: Bearer $ANTHROPIC_API_KEY"
```

Here `anthropic-version` has the value `2026-10-21`, and the `Authorization` header carries the API key as a Bearer token.